A wedding-catering quote agent handles guest counts and menus well, but its developer has bolted on a clumsy escape hatch. When a request gets complicated, the app ends the turn, sends the conversation to a second model, and pastes that opinion into a fresh message. The developer wants the agent to get the second opinion without stopping.

On Claude Managed Agents, where Anthropic runs the agent loop and each session references a stored agent configuration, the advisor covers this. An advisor is a model that the session can consult in the middle of a turn. It is configured inside the agent's `multiagent` setting:

```
advisor: {type: "enabled", model}
```

Here `model` names the advisor model. To add it to the existing catering agent, the developer updates that agent with `POST /v1/agents/{id}` and does not create a new one. Sessions already running keep the version they pinned at creation.